Some operations in Viktor's Model Context Protocol (MCP) server simply succeed and leave nothing to report. Unsure what to return, he invented a filler payload with the word "done" in it, which the client developers on his team then had to learn to ignore.

The MCP 2026-07-28 schema names this case. `EmptyResult` is a result that indicates success but carries no data, and it is defined as a `Result`:

```ts
type EmptyResult = Result;
```

Because an `EmptyResult` is a `Result`, it fits the `result` field of a `JSONRPCResultResponse`, the successful response to a request, which also requires `jsonrpc: "2.0"` and an `id`. Viktor removes the filler word and types the outcome of those operations as `EmptyResult`, so success is expressed without made-up data.